"Silent-failure watch" is one of three scheduled tasks that the Fullstory connector's Claude marketplace listing suggests giving to Claude. In this job Claude checks key flows hourly, looking for user frustration that has no logged error, and flags anything new. The name refers to silent failures, which the Fullstory listing describes as failures that never threw an error.